Before a museum audio-tour company ships long narration scripts that Claude finishes across more than one call, its product manager asks two things: is the capability in beta, and under which terms is it offered?

The capability is Resumable Messages on the Claude API, which lets a long response pause and continue in a later request by means of a resumption token. It is in beta. Requests opt in through the `anthropic-beta` header:

```
anthropic-beta: resumption-2026-10-08
```

As a beta feature, it is provided under the company's agreement with Anthropic, for example the Commercial Terms of Service, together with the Beta Services section of the Service Specific Terms. Besides the header, the first request includes `"resumption": {"type": "enabled"}`. The release notes for the narration tool can therefore describe continuation as resting on a beta Claude API feature.